Kwame supports an internal booking tool whose Zoom sign-in fails at the last step, and he wants to try trading the login code for tokens by hand from a terminal. The tool uses PKCE (Proof Key for Code Exchange), so the request must include the `code_verifier`, the secret whose hash was sent during authorization.

The Zoom plugin's PKCE guide in Anthropic's knowledge-work-plugins repository does this with a curl POST to `https://zoom.us/oauth/token`. It sends form-encoded data and an `Authorization: Basic` header holding the base64 of `CLIENT_ID:CLIENT_SECRET`:

```bash
curl -X POST https://zoom.us/oauth/token \
  -H "Authorization: Basic $(echo -n 'CLIENT_ID:CLIENT_SECRET' | base64)" \
  -H "Content-Type: application/x-www-form-urlencoded" \
  -d "grant_type=authorization_code" \
  -d "code=YOUR_AUTH_CODE" \
  -d "redirect_uri=YOUR_REDIRECT_URI" \
  -d "code_verifier=YOUR_CODE_VERIFIER"
```

A successful exchange should return an `access_token` and a `refresh_token`, among other fields.